At a university research computing group, new Code sessions in Claude Desktop on 3P keep opening on a model that the lab's analysts didn't want, and each of them switches by hand every morning. The group's administrator has posted a reminder note about it.

The cause is the order of entries in the configuration key `inferenceModels`. This key populates the model picker in Code sessions, and its first entry is the default for new Code sessions. To change what the analysts start with, the administrator moves the preferred model to the top of the list; the remaining entries still fill the picker.

`inferenceModels` is an always-applied key, passed directly to the Claude Code process. Neither user-level Claude Code settings nor a separately deployed `managed-settings.json` can override it, so the fix belongs in the desktop configuration.